**Small set of hints or a big vocabulary?**

*Long-time MCP server author. Is the direction to keep tool annotations minimal, or to open them up into something extensible?*

Neither direction is chosen in the charter of the MCP Tool Annotations Interest Group. It lists the right level of granularity as an open question and frames it as a choice between a few well-defined hints and a richer, extensible vocabulary.

For reference, the current tool annotations in the Model Context Protocol are `readOnlyHint`, `destructiveHint`, `idempotentHint` and `openWorldHint`. Whether those adequately serve server and client authors is something the group evaluates, along with whether structural changes to the annotation system are worth adding. The group's conclusions are recommendations on design, coherence and prioritization, and specification changes still have to pass through the SEP process.